Making a new agent, changing it later, checking which versions of it exist, and putting it away are all covered by Claude Managed Agents. Each need maps to one lifecycle operation on the agent. A developer uses create for the first, update for the second, list-versions for the third and archive for the last. Someone who wants to look back over an agent's versions is therefore looking for list-versions.